"I'll get to it," says the manager of a city recycling service, two weeks after receiving 600 resident questions meant for testing a Claude-powered sorting assistant. She has read perhaps the first thirty.

Those questions are the inputs of an eval, a repeatable scored test of the app, and they need her approval as the person who owns the service. A set well past a hundred cases tends not to get read in full, and an approval of unread cases defeats the purpose of the sign-off.

The developer can trim the set to the fifteen-to-a-hundred range suited to a first eval and grow it later. If the large set stays, the review gets split. The manager reads a stratified sample, meaning cases drawn from each kind of question (glass, electronics, pickup days, bulky items), and programmatic checks cover the cases that she doesn't read.